**I've built chatbots before, but never on Zoom. What order of steps does the Zoom plugin's team-chat skill suggest for wiring an LLM into Team Chat?**

The team-chat skill of the partner-built Zoom plugin for Claude, in the anthropics/knowledge-work-plugins repository, recommends a flow of five steps for Zoom Team Chat:

1. Receive the `bot_notification` event.
2. Extract the user's text and the channel context.
3. Classify the intent with your LLM (large language model).
4. Execute safe backend actions.
5. Send a structured response back to Team Chat.

In this flow the model's work comes third, after the text and channel context have been extracted and before any backend action is executed. The sequence starts with the incoming event and ends with the structured reply to Team Chat.